Continuing a Claude Messages API conversation after the executor model has consulted an advisor model requires no decryption on your side, because the server handles that when the advice is resent. Your application's job is to include the advice verbatim in subsequent requests, readable or not. The rule covers both variants of the beta advisor tool's `advisor_tool_result` block: `advisor_redacted_result` and `advisor_result`.